**Q: What does `/claude-api cost-optimize` do differently from `/claude-api hillclimb`? I already have an eval and don't want to throw it away.**

The starting point differs. A hill-climb works from the eval's failures: run it, read what went wrong, change the Claude-powered app, repeat. `/claude-api cost-optimize` begins from where the money goes instead.

Your eval stays in use, because `/claude-api cost-optimize` relies on it to check that quality holds. It is the suggested next workflow when the hill-climb's goal was neither cost nor latency and cost still matters to you. Under those conditions, the hill-climb's final report names it as the follow-up.